An operations team builds an assistant that fills in supplier web forms, reads inventory through an MCP server, and submits purchase requests through its own `create_purchase_request` function. While migrating to Claude Sonnet 5.6, a developer writes one loop that switches on schema enforcement for every entry in the tool list.

That loop goes too far. On Claude Sonnet 5.6, `strict: true` turns on strict tool use and belongs only on the tools that need it. Three toolsets don't accept the flag at all: MCP, computer use and browser use. For this assistant, the browser use toolset and the MCP toolset stay as they are, and only `create_purchase_request`, whose input has to follow its schema, gets `strict: true`. That tool also needs `additionalProperties: false` on every object in its schema, which must stay within the subset of JSON Schema that strict tool use supports.